Before taking a vendor call, a consulting firm's head of operations wants to know whether the people behind a spreadsheet tool have done this work themselves, and who funds them.

For Crunched, the AI Excel analyst built on Claude, Anthropic's case study answers both questions. Philip Borge, CEO and co-founder, and Michael Sakowski, co-founder, built Crunched after spending 10,000+ hours in Excel at McKinsey's private equity practice. They ran into the problems the product targets while working there. "Excel modeling is too slow and too error-prone," Borge said. "We were solving our own problem, and we knew millions of other finance and consulting professionals faced the same challenges." The company is backed by First Round Capital, Y Combinator, 20VC and others.